A half-written prompt in Claude Code can be set aside and recovered later with its cursor position, pasted content, and input mode intact. The key for both steps is `Ctrl+S`. The first press, made while the input has text, puts the text in the stash and clears the prompt. Restoring happens on a later press against an empty prompt. If what you set aside was a `!` shell command, it reappears in shell mode.